**Timeouts with the Anthropic Python SDK: which status code should I check?**

There isn't one to check. A timeout leaves you without a response from the Claude API, and so does a network failure. The Python SDK raises `anthropic.APIConnectionError` for errors of that kind, so give it a branch of its own:

```python
try:
    client.messages.create(
        model="claude-opus-5-6",
        max_tokens=1024,
        messages=[{"role": "user", "content": "Hello, Claude"}],
    )
except anthropic.APIConnectionError:
    print("Connection failed")
except anthropic.APIStatusError as e:
    print(e.status_code)
```

Here `client` is `anthropic.Anthropic()`, and the pattern needs the latest SDK version. `anthropic.APIStatusError` handles the cases where the API did send an error response. Streaming has an exception: if the connection drops in mid-stream, the `APIConnectionError` branch might not catch it.